A QA lead wants Claude to help inspect a staging site and is drawing up a list of the ways it could look at a page. She needs the exact key names before she can decide which to offer.

The Claude Messages API browser toolset (`browser_toolset_20260801`) is one `tools` entry declaring a family of browser members. Seven of those members are `find`, `read_page`, `get_page_text`, `read_console`, `read_network`, `screenshot` and `zoom`. Each can be configured under its own key in the entry's `configs` object. Since the default for whether a member is offered varies by member, she can state her choice outright:

```json
{
  "type": "browser_toolset_20260801",
  "configs": {
    "read_console": {"enabled": true},
    "read_network": {"enabled": true}
  }
}
```

The five members left out of `configs` here fall back to their own defaults.